**Q: My Zoom App opens as an empty panel and the console shows nothing. That has to be a bug in my JavaScript, right?**

The Zoom Apps SDK troubleshooting guide in the Zoom plugin (part of Anthropic's knowledge-work-plugins repository) points somewhere else. It attributes a blank panel with no errors to the app's domain being missing from the allowlist, which is a Zoom Marketplace setting. To fix it, open the Marketplace, go to Feature > Add Allow List, and add your domain. The guide's diagnostic workflow treats JavaScript problems as a separate branch, identified by console errors such as "redeclaration", "not defined" or "not configured". With a blank panel and a clean console, the domain allowlist is the thing to check.